**`Plugins.Shares.List` in the Anthropic Go SDK (beta)**

`client.Beta.Organization.Plugins.Shares.List` returns the shares of an organization plugin. It is a beta method in the Anthropic Go SDK that accepts a context, the plugin ID and `anthropic.BetaOrganizationPluginShareListParams`. The request it sends is GET /v1/organizations/plugins/{plugin_id}/shares, and the result is `*pagination.PageCursor[anthropic.BetaPluginShare]` plus an error. The plugin Shares resource defines nothing besides `List`.

```go
// params: anthropic.BetaOrganizationPluginShareListParams
page, err := client.Beta.Organization.Plugins.Shares.List(ctx, pluginID, params)
```